**I've started sending everything to subagents in Claude Code. Are there tasks I should just keep in the main chat?**

Yes, four situations favor the main conversation. Stay there when the task calls for frequent back-and-forth or iterative refinement. Do the same when several phases share significant context, as planning, implementation, and testing often do. A quick, targeted change belongs in the main conversation too.

The fourth case is when latency matters. A subagent runs in its own context window, and unless it is a fork of the conversation, it starts fresh and may need time to gather context before it can do the work.